Marguerite is trying to reproduce a colleague's bug report on her Mac. The colleague was running Claude Code 2.1.89, and the usual one-line install gives Marguerite the newest build instead. She cannot see where to put a version number when the script is being piped straight into `bash`.

On macOS, Linux, or WSL, the answer is `bash -s`, followed by the argument for the Claude Code native installer. To get exactly the colleague's version, she runs:

```bash
curl -fsSL https://claude.ai/install.sh | bash -s 2.1.89
```

The same slot accepts a release channel. Should she later want the stable version, she swaps the number for the word `stable`:

```bash
curl -fsSL https://claude.ai/install.sh | bash -s stable
```

A channel chosen this way also becomes her default for auto-updates. Leaving off `-s` and the argument entirely installs the latest version.